**Can my Claude Desktop users reach our LLM gateway without me handing everyone the same API key?**

Yes. Set up single sign-on between Claude Desktop and the gateway. Each person then signs in with their own work account through Microsoft Entra ID, Okta, or another OpenID Connect (OIDC) provider, and you distribute no shared API key at all.

The flow has three parts. The user signs in through their browser. From then on, Claude Desktop attaches a token that belongs to that user to every request it sends to your gateway. The gateway checks the token to confirm who is calling. The provider must be one that doesn't require a client secret, which rules out Google Workspace.